**The agent toolset's `configs` field and the web tools on Bedrock**

`configs` (`Configs` in C# and Go) holds entries that name individual tools in the agent toolset, the set of built-in tools in Claude Managed Agents. On Amazon Bedrock, where the product is in beta, two names must stay out of it: web search and web fetch. Neither tool is available there, and a request with an entry for either one returns a 400 error. An entry meant only to switch the tool off triggers the same error.